A customer's click on approve doesn't finish the linking, since your back end still has four jobs in a fixed order. It confirms that `state` and `iss` are what it expects, looks for an `error` parameter, trades the code in at once, and saves the response, whose OAuth tokens won't be returned a second time. All of this starts when `auth.claude.com` redirects the browser to your app, the callback step of Linked billing (beta, Claude Platform OAuth).